Two different questions about a Claude Managed Agent on Amazon Bedrock have two different timestamps in the beta `GET /anthropic/v1/agents` response. For the moment the agent first came into being as version 1, a time that no later version alters, the field is `created_at`. For the moment the particular version on display was written, the field to read is `updated_at`.